**Attended and recurring runs in Claude Managed Agents, compared**

Claude Managed Agents (beta) is designed for work that does not finish in one exchange. Its best fit is long-running, asynchronous tasks, the kind that occupy minutes or hours and chain multiple tool calls. Such work can reach the service in two patterns.

**Pattern one: a person or application starts the task and stays involved.** A developer asks Claude to survey competing open-source libraries and write up a comparison. Twenty minutes in, she realizes that one library is irrelevant. Her application has two tools for this moment. It can send another user event (a message from the application to the agent), which guides the agent while the run continues. It can also interrupt the agent to change direction. Neither requires letting the run complete first.

**Pattern two: the calendar starts the task.** The same developer decides that the comparison should be refreshed regularly. Scheduled deployments cover this case by running an agent again and again on a cron schedule.

| Need | Feature |
| --- | --- |
| Adjust work in progress | Additional user events |
| Change direction | Interrupt |
| Repeat at set times | Scheduled deployments |

**What the patterns share.** In both, Claude works as an autonomous agent in a fully managed environment. For the library survey, that means browsing the web, reading files, and running commands and code securely to try each library. The harness beneath the agent supplies built-in prompt caching, compaction and further performance optimizations, so the developer does not implement them for either pattern.